**An MCP client returns server state untouched**

Returning the server's state string exactly as received is an MCP client's duty when it retries a request after an incomplete response. Looking inside the string, parsing it, changing it or assuming anything about what it holds is prohibited. The reverse case is equally strict: when the incomplete response carried no state, the retry must not contain any. Model Context Protocol proposal SEP-2322 (Multi Round-Trip Requests, created 2026-02-03, status Final) states these as MUST and MUST NOT rules for the `requestState` field of an `InputRequiredResult`.